`high` is the effort level to start with on Claude Fable 5.2 and Claude Mythos 5.2. Effort is Claude Platform's parameter for token spending, and on these two models most of the capability gain is already present at `high`. Beyond it, improvements are uneven and vary with the task. Use `xhigh` for your hardest long-running coding and agentic work, once you have measured a gain there. Drop to `medium` or `low` wherever your evals show that quality holds.